**Three verdicts and one sentence**

A product manager who asks a quick legal question over Slack DM can be answered with a verdict and one sentence stating the call and why. The verdict is ✅ Fine, ⚠️ Needs a look or 🛑 Hold. Extra detail is attached only to the last two: the scope and duration of the look for ⚠️, and the person to talk to and the timing for 🛑. This compact layout is the short form that Anthropic's claude-for-legal repository specifies in the product-legal plugin's `is-this-a-problem` skill.